A system prompt can request reflection in a Claude API tool loop, asking Claude to think over a result before acting on it. Anthropic's inventory agent tutorial stores its prompt in a Python constant and sends it to `claude-opus-5-6` as `system=SYSTEM` in `client.messages.create`:

```python
SYSTEM = (
    "After each tool result, reflect on what it shows and "
    "plan your next step before you act."
)
```

The same request also enables adaptive thinking and lists the `get_record` tool, which fetches product and supplier records.